The marker "— pending assigned benchmark" is one of two options Claude has in a Claude for Financial Advisors review when a benchmark return cannot be tied to the household or account; the other is to name what the figure is measured against. The precaution exists because platform benchmark fields can hold an asset-class index return that looks plausible, "a real figure answering a different question." A bare field for a position or index is insufficient, whereas a performance report stating the household's benchmark qualifies. Anthropic's `portfolio-rebalance-review` skill sets this rule.